"Stop the first project" is the last step of the no-gap Docker Compose change for a Claude Enterprise MCP tunnel. With `OLD` and `NEW` holding the two Compose project names, the command stops the first project's tunnel client, removes that project, and records the new name in `.env` as `COMPOSE_PROJECT_NAME`:

```bash
docker compose -p "${OLD:?}" stop tunnel-client && docker compose -p "${OLD:?}" down &&
  sed -i."${NEW:?}" '/^COMPOSE_PROJECT_NAME=/d' .env && rm ".env.$NEW" &&
  printf '\nCOMPOSE_PROJECT_NAME=%s\n' "$NEW" >> .env && unset OLD NEW
```

Afterward, `docker compose ps` lists the new project's containers.